**Shape of the `precondition` object**

`precondition` is the parameter that adds optimistic concurrency to a memory update in Claude Managed Agents memory stores (beta). Its `type` is `"content_sha256"`, and its `content_sha256` key holds the content hash that the caller read. The write goes through only while the stored hash equals that value, so a concurrent write isn't overwritten. In the Python SDK, where `mem` is the memory as read earlier and `store` is its store:

```python
client.beta.memory_stores.memories.update(
    memory_id=mem.id,
    memory_store_id=store.id,
    content="CORRECTED: Always use 2-space indentation.",
    precondition={"type": "content_sha256", "content_sha256": mem.content_sha256},
)
```